On the metadata that `client.Files.Upload` returns, `ExpiresAt` is a `time.Time` field giving the expiry of a Claude Files API file. When the file has no expiry, the Go SDK leaves it as the zero `time.Time`.

```go
temporary, err := client.Files.Upload(ctx, anthropic.FileUploadParams{
    File:             anthropic.File(report, "report.pdf", "application/pdf"),
    ExpiresInSeconds: anthropic.Int(86400),
})
if err != nil {
    log.Fatal(err)
}
fmt.Println(temporary.ID, temporary.ExpiresAt)
```

Use `client.Files` with no beta header (SDK 1.65.0 or later). Requests that send `files-api-2025-04-14` get the expiry back only when it was set.